Tom staffs a federal office's help desk and is drafting a login guide. His first draft tells employees to click the Claude icon in Microsoft My Apps, as they do for other tools. That route is not supported in Claude for Government. Starting from the application's tile in an identity provider's app portal doesn't count as a supported entry point, and neither does a sign-in test launched from the provider's admin console.

Tom rewrites the guide around the two supported starting points. An employee either opens a Claude app, such as Claude Desktop, where the choice is **Sign in with your organization**, or goes to the web portal in a browser. From either place, Claude for Government sends the person on to the agency's identity provider.